For a sailing app that plans coastal passages around tides, a developer has collected two hundred test trips to decide between Claude Sonnet 4.6 and Claude Sonnet 5. The test harness pairs runs that share a setting name, `medium` against `medium` and `high` against `high`.

Those names are levels of the Claude API's effort parameter, which trades intelligence against token spend, and they don't line up across the two models. Roughly, Claude Sonnet 5 at `medium` is comparable in intelligence to Claude Sonnet 4.6 at `high`.

When benchmarking these models, match settings by the observed length of the thinking rather than by effort name. The developer should run each model at several effort levels, record how long the thinking is, and compare runs of similar length. Claude Sonnet 4.6 doesn't think on requests that lack a `thinking` field, whereas Claude Sonnet 5 does.